**Q: Which Claude models refuse `top_p` and `top_k`? I maintain a shared request builder that attaches sampling settings to every call.**

The Claude API returns a 400 `invalid_request_error` when a request carries `temperature`, `top_p` or `top_k` and targets any of these models:

- Claude Opus 5.6, Claude Opus 5.5 and Claude Opus 5
- Claude Sonnet 5.6
- Claude Fable 5, Claude Fable 5.1 and Claude Fable 5.2
- Claude Opus 4.8 and Claude Opus 4.7

All three sampling parameters are affected, so trading `temperature` for `top_p` doesn't help. Have your builder leave the parameters out when the target is one of those models. A 400 is not retryable, so resending the same body fails again until the parameter is removed.